The review handoff in the road trip planner quickstart (anthropics/claude-quickstarts) passes the planner agent's itinerary to a reviewer agent on Claude Managed Agents, and it shows up as thread events in the app's rail. An itinerary with no such events has two possible causes: the question was small enough that the planner prompt's "skip the review" branch applied, or the planner's roster is empty. Ask for a full multi-day itinerary, and check the roster with:

```bash
ant beta:agents retrieve --agent-id "$(jq -r '.resources["./agents/roadtrip-planner.md"].id' claude-lock.json)" --transform multiagent
```